**Q: A colleague told me mgdb has seven tools with Foldseek or AFDB in the name. Correct? What are they called exactly?**

Your colleague has the count right. The mgdb plugin in the Claude marketplace, a read-only database of proteins from public genomes and metagenomes, lists these seven:

- `foldseek_search`
- `foldseek_search_afdb`
- `foldseek_search_esmatlas`
- `foldseek_search_all`
- `foldseek_to_3di`
- `foldseek_afdb_status`
- `afdb_structure`

Six of them begin with `foldseek_`, and `afdb_structure` is the only one that doesn't. They sit alongside the plugin's other tools, such as `seq_search` and `protein_get`. mgdb as a whole can search for distant relatives of a protein by sequence or by structure.